**Worked Example: A Repeat Shipping Complaint in WooCommerce Customer Support by Chatway**

Suppose a shopper at a WooCommerce store writes in through live chat: a parcel is late, and the shopper says this has happened before. A support lead handles the conversation with WooCommerce Customer Support by Chatway, a plugin in the Claude marketplace. Three of the plugin's skills apply.

*Gathering background.* The lead first asks for the shopper's history. That request suits `chatway-customer-context`, which reviews a customer's history, previous issues and past interactions in Chatway before a response is written. Repeat issues are among its intended uses, as are account context and handoff briefs.

*Writing the answer.* Next the lead asks for a reply draft. The `chatway-ai-reply-assistant` skill drafts and sends customer replies, drawing on the conversation history and the store's Chatway knowledge base. It is intended for answering live chat conversations or support tickets and for preparing drafts.

*Meeting a limit.* The shopper then asks the store to check the order's current status. The plugin has no direct access to live orders and works with Chatway conversations, so it cannot look the order up directly.

*Passing it to a person.* The lead turns to `chatway-smart-routing`, which identifies Chatway conversations that require human assistance and routes them to the right support agents. A live chat handoff is one of its intended uses, along with support escalations, ticket assignment and helpdesk routing. The lead can also ask `chatway-customer-context` for a handoff brief, a summary for the agent who takes over.